Pick one bucket and enter it twice. A workspace using Enterprise Frontier Safeguards (EFS, beta) on Claude Models on Google Cloud (Anthropic managed) has two storage settings in the Claude Console, and the later one is strict: no bucket means a failed save, and a saved bucket can't be cleared while the workspace stays on EFS. Talk to the Anthropic account team before saving if that setting is absent, and before connecting a different bucket if yours is refused. The settings, in order, are **Sealed Safety Data storage** and **Safety Case and Transcript storage**.